Nearly 90% of surveyed organizations were using AI to help with coding in late 2025. Because agentic coding had grown over the preceding 12 months, Anthropic regarded so high a share as unsurprising. The finding came out of a survey of technical leaders in the United States, conducted jointly by Anthropic and Material, and it is published in The 2026 State of AI Agents Report.